**An agent built with the shared key is missing from your list**

Last month you built an agent using the shared server API key, and after signing in with your own identity provider token you no longer find it in the list. Asking for its ID gives the same response as asking for an ID that doesn't exist. A self-hosted Claude Managed Agents server behaves this way for the `developer` and `user` roles, which don't see resources created by someone else, including those made with the key before single sign-on was on. Callers in those roles also can't share a resource with a group or another caller.